# Code review: an onboarding script for Claude Code plugins

This script is meant to run unattended from a repository clone on a new hire's machine, before Claude Code has ever been opened there. The team's marketplace (its plugin catalog) registers under the name `your-org`, and its `formatter` plugin installs by running a command that the marketplace names, known as a `command` source.

```bash
claude plugin install commit-commands@claude-plugins-official
claude plugin marketplace add gitlab.example.com/your-group/your-marketplace.git
claude plugin install formatter@your-org
```

**Line 1: missing marketplace.** Until someone opens an interactive Claude Code session on the machine, Anthropic's official marketplace isn't registered. The script needs to add `anthropics/claude-plugins-official` before installing from it.

**Line 2: bare address.** Without a prefix, Claude Code reads this as GitHub `owner/repo` shorthand and rejects it. Use the full clone URL with `https://`, or the `git@host:path` form for SSH. The team wants tag `v1.0.0`, so append `#v1.0.0`. The `#ref` suffix pins a branch or tag and also works on GitHub sources, as in `your-org/plugins#v1.2.0`.

**Line 3: wrong scope.** `claude plugin install` needs no session, which suits a script, but it defaults to user scope. The formatter is meant for everyone in this repository, so pass `--scope project`. (`--scope local` is the other alternative.)

**Line 3: unanswered prompt.** For a `command` source, the installer shows the command and asks for acceptance before it runs. Nobody is present to answer, so add `--yes`.

Revised version:

```bash
claude plugin marketplace add anthropics/claude-plugins-official
claude plugin install commit-commands@claude-plugins-official
claude plugin marketplace add https://gitlab.example.com/your-group/your-marketplace.git#v1.0.0
claude plugin install formatter@your-org --scope project --yes
```

In a terminal, the last command ends by printing `Installed plugin: formatter@your-org (scope: project)`.